Two different errors fill the logs of a spreadsheet-formula helper on its first day serving business clients through Google Cloud. The retry wrapper treats them alike, and nobody knows which part of the setup to inspect.

Both errors belong to Enterprise Frontier Safeguards (EFS), the beta feature (Preview on Google Cloud) that keeps retained prompts and responses in the platform's own bucket. On Claude Models on Google Cloud (Google managed), they point to separate checks:

- `storage_bucket_required`: confirm that the bucket for the request's region is active and that EFS is turned on for the project.
- `storage_not_approved`: confirm that the request names an active user profile, the per-customer record sent in `anthropic-user-profile-id`.

Timing matters for the second error. A newly created profile can take a minute or more to reach Google Cloud.